**Decision guide: should a request set `task_budget.remaining`?**

On the Claude API, a task budget (beta, header `task-budgets-2026-03-13`, available on models such as `claude-opus-5-6` and `claude-sonnet-5-6`) is an object in `output_config` with `type`, `total` and an optional `remaining`. The last field carries over a budget remainder from a prior request and defaults to `total`. Whether to set it depends on what your client does to the message history.

**Your loop resends the complete history, unedited, on each request.** Leave `remaining` out. The server tracks the countdown from what you send. A growing payload is no reason to intervene, because the budget drops only for tokens Claude generates and for content it is seeing for the first time. Earlier messages of the turn are charged once regardless of how many requests repeat them.

**Your code summarizes, compacts or otherwise rewrites the history between requests.** Set `remaining`. After such a rewrite the server cannot recall how much of the budget the pre-compaction work used. Supplying the field lets the countdown pick up where it stood, whereas omitting it resets the count to `total`.

**You have compacted once and are now sending ordinary tool-result requests.** Keep passing the `remaining` value that you computed at compaction, on each of these requests, and keep it unchanged. Lowering it request by request is a mistake.

**You compact a second time.** This is the moment to revise the number. The spent-token figure behind `remaining` changes only when the history is replaced, so update it to cover everything removed so far and send the new value from that request onward.